**I'm fairly new to Terraform and have just pointed the Anthropic provider at one of our RBAC groups. What information about the group do I actually get back?**

In the Anthropic Terraform provider (`anthropics/anthropic`, public beta), the `anthropic_rbac_group` data source returns six read-only attributes for the RBAC (role-based access control) Group named by its `rbac_group_id` argument:

- `created_at`: an RFC 3339 timestamp of when the group was created
- `id`: the group's ID
- `name`: the group's name
- `role_ids`: the IDs of the RBAC Roles attached to the group
- `source_type`: how the group was created, either `"direct"` or `"scim"`
- `updated_at`: an RFC 3339 timestamp of the group's last update

All of them are Strings except `role_ids`, which is a List of String.